**The shared shape of HubSpot CRM objects**

Anthropic's claude-tag-plugins repository on GitHub holds plugins that connect @claude to common SaaS services. Its hubspot plugin includes a skill named hubspot-api, and that skill's `references/api.md` file is an endpoint reference for the HubSpot CRM API. Request setup, meaning the bearer header and the `hsapi()` helper, is covered in the skill's `SKILL.md` instead. The reference opens with a warning: do not mix `v3`/`v4` path forms and date-based path forms in one workflow.

The v3 endpoints for creating, reading, updating and deleting records (CRUD) sit under `/crm/v3/objects/{type}`, and their shape is the same whatever fills `{type}`. The reference names `contacts`, `companies`, `deals`, `tickets`, `products`, `line_items`, `quotes`, `calls`, `emails`, `meetings`, `notes`, `tasks`, `communications`, `feedback_submissions`, `leads`, `goals`, `orders` and `carts`, plus any custom object, written `2-<n>` or `p_<name>`.

Two operations act on the collection path. `GET /crm/v3/objects/{type}` lists records and accepts `limit` (at most 100), `after`, `properties` as a comma-separated list, `propertiesWithHistory`, `associations` as a comma-separated list of object types, and `archived`. `POST /crm/v3/objects/{type}` creates a record from the body `{properties, associations?}`, where the question mark marks an optional field.

Adding an ID to the path addresses a single record. `GET /crm/v3/objects/{type}/{id}` reads it, with the params `properties`, `propertiesWithHistory`, `associations`, `archived` and `idProperty`. `PATCH /crm/v3/objects/{type}/{id}` updates it with the body `{properties}` and takes `idProperty` as a param. A request written for `contacts` therefore keeps its structure when `{type}` becomes `tickets` or a custom object.